**Q: Our Owner just uploaded a CA to our Claude Enterprise MCP tunnel and the fingerprint doesn't match mine. Should we revoke everything in the list and start clean?**

Don't clear the list. Revoking a certificate authority (CA) that is in use makes requests through the MCP tunnel fail, so the Owner should revoke only the row that was just added and then add `ca.crt` again.

Make sure the comparison is done properly, too. Have the Owner copy the full fingerprint from the new row, and compare it with the SHA-256 fingerprint you print locally from the directory holding `ca.crt`:

```bash
openssl x509 -in ca.crt -noout -fingerprint -sha256 | cut -d= -f2 | tr -d : | tr A-F a-f
```

This comparison belongs after every CA upload to the tunnel.